Building an application or an integration on Claude models calls for API keys and access to the models. Anthropic supplies both through its developer platform, which is named the Claude Console. A developer who already has a paid Claude subscription for chat still sets up Console access separately, since the subscription and the Console are distinct products and Claude API usage carries its own billing.